The synthesis phase of asset-comps, a workflow in the `anthropics/life-sciences` repository that sorts a drug's competitors into levels, allots one paragraph of 3-6 sentences to each marketed competitor at Level 1 or 2. Five things go into it. Mechanism takes one sentence, efficacy is given with specific numbers, and safety is given with incidence rates. Limitations cover who can't use the drug and where it falls short, while positioning says when physicians use it.